**We run on Claude Platform on AWS. I assume I need an Admin API key to pull usage and cost, and that one call returns the whole org?**

Neither assumption holds. Both endpoints of the beta Usage and Cost Analytics API, `GET /v1/organizations/analytics/usage` and `GET /v1/organizations/analytics/cost`, work on Claude Platform on AWS, but you send requests to the Claude Platform on AWS base URL using that platform's authentication. An Admin API key is not the credential there. Permission comes from AWS IAM, through the `ListAccountUsage` and `ListAccountCost` actions.

A single request also sees only the workspaces located in the AWS region of the endpoint it was sent to. If your workspaces are spread over several regions, call the endpoint in each of those regions to cover the entire organization.